**Why a local scheduled task may start running in the cloud**

A scheduled task that used to run on a computer can end up running in the organization's Claude Enterprise cloud after Claude Desktop is migrated off a cloud provider. Three conditions are behind this: the task is in the Claude tab and on, its owner can run cloud tasks (having **Chat and Cowork unified** on is one way), and the organization doesn't have the HIPAA configuration applied. With that configuration, no task moves. Migrated tasks are eligible along with others. Claude Desktop itself performs this move of scheduled tasks to the cloud.